**Comparing Claude Opus 5 and Claude Opus 5.5 at equal effort**

A side-by-side test of these two models is uneven if both run on defaults: Claude Opus 5 uses `high` effort, and Claude Opus 5.5 uses `medium`, as do Claude Opus 5.6 and Claude Sonnet 5.6. To match them, choose the same level for each Claude API request from `low`, `medium`, `high`, `xhigh` and `max`, and state it explicitly. The level goes in `output_config.effort`, written in TypeScript as:

```typescript
output_config: { effort: "medium" }, // low | medium | high | xhigh | max
```